A school administrator resizes his browser window and wonders why the headline number boxes and the graphs rearrange at different widths. His dashboard uses the styling of the build-dashboard skill (`/build-dashboard`) from Anthropic's Data Analyst plugin, in the GitHub repository anthropics/knowledge-work-plugins. Both rows are CSS Grids, with different minimum column widths:

```css
.kpi-row {
    display: grid;
    grid-template-columns: repeat(auto-fit, minmax(200px, 1fr));
}

.chart-row {
    display: grid;
    grid-template-columns: repeat(auto-fit, minmax(400px, 1fr));
}

.chart-container canvas {
    max-height: 300px;
}
```

KPI cards, which hold the headline numbers, get columns of at least 200px, while charts get columns of at least 400px, so fewer charts than cards fit side by side. However wide a chart becomes, its canvas is capped at a height of 300px.